**Endpoint status** is one of five readings in the endpoint health area of the Inference hooks settings page, where Claude Enterprise administrators monitor their AI security server. It reads Healthy, Tripped, Not enforcing, or, until an endpoint is saved, Not configured. **Failures per minute** averages webhook failures across the last 2 minutes. **Block rate** gives denials as a share of the server's verdicts and appears while the rollout percentage is under 100. **Circuit breaker tripped** tells when the breaker, which stops enforcement after sustained failures, last tripped, if it has. **Recent errors** lists failures.